A build engineer, Fatima, is wrapping the Anthropic Terraform provider's compatibility test in a shell script. Her script has to distinguish a change that has a problem from a test that never got going.

The tool is tfcompat, the breaking-change check in `tools/tfcompat/` of the anthropics/terraform-provider-anthropic repository, and its exit code carries that distinction. Code 0 means the change is compatible. Code 1 means that tfcompat found a breaking change or a path it could not test. Code 2 means that the tool could not run. Fatima should note that 1 covers two cases, so her script cannot report a confirmed breaking change from that code alone; an untestable path produces the same number. A 2 gives no verdict on compatibility, since the check did not run.